**A support transcript shows a label that the developer never created**

While reviewing a transcript, a developer spots Claude referring to a slow call by a short label found nowhere in the application's code. The customer in that chat could read it too, as could anyone shown Claude's responses or thinking. The label came from text that the Claude Messages API adds to results when a call is answered as running and finished later. Seeing it quoted alongside supposed tool output says nothing about authenticity. It is the async tools reference.